An online furniture store has an `issue_refund` tool. The developer sets `"allowed_callers": ["code_execution_20260120"]` on it, assumes that refunds can now come only from Claude's scripts, and deletes the handler branch for ordinary calls.

That assumption is unsafe. In programmatic tool calling on the Claude API, where Claude's code calls tools from a code execution container, `allowed_callers` controls how a tool is presented to Claude, and it is validated against the request's `tool_choice` parameter. It is not a hard API-level block on direct calls. Claude, here `claude-opus-5-6`, is strongly guided to respect the field, yet the client should still be ready for a direct `tool_use` block for any tool that it defines.

The developer restores the branch for blocks with `"caller": {"type": "direct"}`. He also moves the refund limits into his own server code, since `allowed_callers` must not be relied on as a security boundary.